**I've got an `Option` that I want to hand to a setter in the `anthropic` crate. If it's `None`, does the field get dropped or sent as null? I figured those were the same thing.**

They differ, and the Claude API Rust SDK (in beta) has you pick. For the setter of a nullable field, meaning one that accepts `null`, import the extension:

```rust
use anthropic::OptionExt;
```

Then call one of two methods on your `Option` before passing it:

- `.or_unset()` leaves the field out of the request when the value is `None`.
- `.or_null()` sends `null` when the value is `None`.

Take care with the second one, because sending `null` often clears a stored value.